**Where late plugin problems appear in Claude Code**

Not every plugin problem in Claude Code is reported at the moment of installation. When a plugin or the marketplace that lists it (a catalog Claude Code installs from) can't be found, can't be read, or isn't trusted, the sign may come later. To look for it, type `/plugin` in a running session and check for a message on the **Errors** tab or an empty **Discover** tab.